**`status`, `period`, `resolution` and timestamps in the example response**

`status`, `period`, `resolution`, `created_at` and `resolved_at` are top-level fields in the example 200 response of the Claude API's Get Spend Limit Increase Request endpoint. The example shows an approved request with a daily period. Its `resolution` is an object whose `type` is `"decision"`, and both timestamps are strings with milliseconds and a trailing `Z`. An excerpt with these sample values:

```json
{
  "created_at": "2019-12-27T18:11:19.117Z",
  "period": "daily",
  "resolution": {
    "type": "decision"
  },
  "resolved_at": "2019-12-27T18:11:19.117Z",
  "status": "approved"
}
```